**The `api-key` header on Microsoft Foundry**

The `api-key` header authenticates a Claude Token Count API request on Microsoft Foundry. It holds the Foundry API key, shown as `$ANTHROPIC_FOUNDRY_API_KEY`, and it takes the place of an `Authorization: Bearer` header. Alongside it, the token-counting request sends the JSON content type and the API version `2026-10-21`:

```bash
-H 'Content-Type: application/json' \
-H 'anthropic-version: 2026-10-21' \
-H "api-key: $ANTHROPIC_FOUNDRY_API_KEY"
```